A `browser_toolset_20260801` entry stands for a whole set of tools. It declares Claude Platform's browser use tool, a client toolset that Anthropic defines and your application executes. With the entry in place, Claude receives 27 member tools by default, among them `navigate`, `read_page`, `left_click`, and `screenshot`. Enabling the optional members adds four more to that set.

```python
tools=[{"type": "browser_toolset_20260801"}]
```

The Python line above is the complete `tools` value for the default 27 members.